**Token prints fine, call is still forbidden**

*`gcloud auth application-default print-access-token` gives me a token, so I must be authorized. Yet Claude Models on Google Cloud (Anthropic managed) answers 403. My teammate runs identical code without trouble.*

A working token and a permission are two separate things. Google Cloud's gateway at `claude.googleapis.com` checks your credentials first. Next it checks whether the caller holds the IAM permission that the request needs. When the caller lacks that permission, Google Cloud returns an HTTP 403 error at that step, which comes before forwarding to Anthropic.

Permissions are granted through IAM roles, so compare the roles held by your identity with your teammate's. Have a role with the needed permission granted to whichever user or service account is actually making the call.